To judge a run against the previous run of the same thing, or against its peers, the merchant agent in Anthropic's anthropics/commerce-agents repository reports the gap at the same point in the cycle, not two totals. The comparable is read through a separate `query_metrics` series, and the agent names it and explains what makes it comparable. A first run or first season has no comparable in the data; the agent states this, describes the pace by itself, and proposes the closest substitute the data holds, marked as one. The `performance-insights` skill sets these steps.